**Q: For organization-owned plugins synced from Git, latest version equals the one members are running. That's always held for us. Still a safe assumption?**

Not anymore. As of December 18, 2026, a Git-synced update to an organization-owned plugin can wait for its content scan, and members keep the version they already have during that wait. The newest version and the served version, meaning the one members get, can therefore differ.

Anthropic said the change would reach organizations gradually, so the assumption may keep holding in your organization for a while and then stop. Update any Plugins API code that treats the newest version as served.